Logging code in a .NET service often needs to tell an error response apart from a connection failure. The Anthropic C# SDK gives each its own type: an error response from the Claude API raises `AnthropicApiException`, while a failure to connect raises `AnthropicIOException`. A final handler for the SDK's remaining exceptions can name the class that they all extend, `AnthropicException`. The `parameters` variable below is a `MessageCreateParams`:

```csharp
try
{
    var message = await client.Messages.Create(parameters);
}
catch (AnthropicApiException e) { Console.WriteLine($"API error response: {e}"); }
catch (AnthropicIOException e) { Console.WriteLine($"Could not connect: {e}"); }
catch (AnthropicException e) { Console.WriteLine($"Other SDK error: {e}"); }
```